**What `workflow_run.status_idle` leaves out**

`workflow_run.status_idle` carries no reason. In Claude Managed Agents (beta) it tells you only that a workflow run, the execution of a program the agent wrote to run many agents, is now paused; reaching the session's budget is one example of a cause. Delivery depends on the kind of pause: one at the budget sends the event, and one after an interrupt might not.